**Workload Identity Federation (WIF) as the credential source for MCP tunnels**

Workload Identity Federation (WIF) provides the access token that every MCP tunnels endpoint on Claude Platform (research preview) requires. The token must hold the `workspace:manage_tunnels` scope and travels as `Authorization: Bearer <token>`. Admin API keys are not accepted on these endpoints. Tunnels in Claude Enterprise are outside this rule, since they have tunnel credentials of their own.